**Q: Admin here. We run the Excel add-in through Amazon Bedrock. I changed our Claude.ai model access settings and the add-in's model list didn't move. What controls it?**

In your setup, Bedrock and your own admin configuration control it. When Claude for Excel connects through Amazon Bedrock, Google Cloud Vertex AI, Microsoft Foundry, or an LLM gateway, the available models come from that platform and the admin's configuration instead of the Claude.ai model access settings. That is why editing those settings had no effect.

To change what users see, look at the models available on your platform and at how you configured the deployment. The guide "Use Claude for M365 with third-party platforms" has the details.